**Why does my script get a 404 for a service account it just created?**

*I make a service account through the Claude Admin API, use its ID on the very next line, and get "not found". Running it again later works. Bug?*

This is expected lag. The service account endpoints can trail behind creation, so an object made a few seconds ago can briefly return 404 or be missing from a list. In the Python SDK, catch `anthropic.NotFoundError` and retry whenever a call references something new. The Claude Cookbook uses this helper, which makes six attempts five seconds apart and re-raises on the last one:

```python
import time
import anthropic

def retry_on_not_found(call, attempts: int = 6, delay: float = 5.0):
    for attempt in range(attempts):
        try:
            return call()
        except anthropic.NotFoundError:
            if attempt == attempts - 1:
                raise
            time.sleep(delay)
```

Pass the API call in as a lambda so each attempt runs it again.